When building the next Messages API request in a tool loop, a developer has to decide what to include from Claude's previous response. The answer is all of it. Any thinking blocks stay in the assistant message together with the tool call, and the new tool result follows. This applies at every step, because with interleaved thinking Claude can produce fresh thinking blocks after each result, and each of those responses is returned complete.